**Q: I set `Content-Length` by hand in my Claude Code HTTP hook's headers. Is that value used?**

Not since Claude Code 2.1.326 (November 16, 2026). That release changed HTTP hooks to ignore two entries in their `headers` setting: `Content-Length` and `Transfer-Encoding`. The length of the hook's request comes from its body instead, so a number you put in `headers` has no effect on it. The same applies to a `Transfer-Encoding` value, which is ignored as well. You can take both entries out of the hook's `headers` setting, because Claude Code disregards them. To confirm that your installation includes this change, run `claude --version`.